**A higher version number does not guarantee the same prefixes**

Changing a Bedrock model ID from Claude Sonnet 5.5 to Claude Sonnet 5.6, or from Claude Opus 5.5 to Claude Opus 5.6, can drop a routing option. In the Fable and Mythos families it runs the other way: Fable 5.2 and Mythos 5.2 have that option, while Fable 5.1, Fable 5 and Mythos 5.1 do not. The deprecated Opus 4.5 has it and the deprecated Opus 4.1 lacks it. The option is the `eu` inference profile prefix on Amazon Bedrock, which Anthropic lists for every Claude model other than those six.